Failing to qualify for an exception to 30-day retention does not leave an organization on Claude Platform on AWS without options. Work that depends on Zero Data Retention (ZDR) can stay on a model that carries no such requirement. Alternative ways of using the restricted models also exist. Eligibility is a question for the Anthropic account representative. The models subject to this rule, Claude Opus 5.6 included, are called Covered Models.